**How does the Zoom plugin suggest laying out an iOS app that uses the Zoom Video SDK? I'm new to it and unsure whether my views should call the SDK directly.**

They shouldn't, in the layout that the Zoom plugin describes. The plugin is a partner-built Claude plugin in the GitHub repository anthropics/knowledge-work-plugins, and its video-sdk skill has an iOS architecture concept page that places one layer between the interface and the SDK. The UI, written in SwiftUI or UIKit, talks to a component called the Session Store / Coordinator. That store is what calls the Zoom Video SDK for iOS. The chain runs from UI to store to SDK, with no direct link from the views to the SDK.